The "Retrieval Augmented Generation" (RAG) module of Claude Academy's "Claude with Amazon Bedrock" course starts with an introduction to RAG. It then teaches text chunking strategies, text embeddings, the full RAG flow and how to implement it, BM25 lexical search, a multi-search RAG pipeline, reranking results and contextual retrieval. A quiz on Retrieval Augmented Generation completes the module.